The scope of the Claude API's preserved-thinking check, which ties thinking blocks to the conversation that produced them, is three parts of a request: `system`, `tools` and earlier messages. Four items fall outside it: `cache_control` markers, `effort`, `max_tokens` and `tool_choice`. Being outside the check does not make a change free, since a top-level `effort` change should still be treated as restarting the prompt cache. Which models are checked, and what a failed check does, vary with releases.